A game studio has two sets of know-how for its agent. Localization rules belong to one particular agent, while release checklists already live beside the game's code on GitHub. The tools programmer wonders whether everything has to be delivered the same way.

Claude Managed Agents (beta) offers two routes for skills, which are reusable, filesystem-based packages of expertise.

The first is attachment. When creating the agent, list skills in its `skills` array (`Skills` in the C# and Go SDKs). This suits the localization rules, uploaded as a custom skill.

The second is loading from a GitHub repository mounted on the session. Skills at `.claude/skills/<skill-name>/SKILL.md` in the repository root are discovered at session start, with no upload and no array entry. This suits the checklists. Discovery runs in cloud sandboxes and needs the agent's `read` tool enabled. Mount only trusted repositories, because their skills are agent instructions.